# Annotated snippet: a Python helper that waits for an agent's report

An application asks a Claude Managed Agents (beta) agent to save a report in `/mnt/session/outputs/`. Files written to that sandbox directory are collected through the Files API, but they do not always appear the instant the agent stops: the session-scoped list may trail by a few seconds after the session goes idle. This helper retries instead of giving up on the first look.

```python
import time

def fetch_output(client, session_id, wanted, attempts=5):
    for _ in range(attempts):
        files = client.beta.files.list(
            scope_id=session_id,
            betas=["managed-agents-2026-04-01"],
        )
        for file in files:
            if file.filename == wanted:
                content = client.files.download(file.id)
                content.write_to_file("output.txt")
                return True
        time.sleep(2)
    return False
```

**`scope_id=session_id`** narrows `GET /v1/files` to one session, identified by a value like `sesn_abc123`. The filter works only with the `managed-agents-2026-04-01` beta header, which is why `betas` is passed explicitly. Java names the parameter `scopeId`, PHP `scopeID`, and C# and Go `ScopeID`.

**`file.filename` and `file.id`** are both present on listed files. The name picks out the report, and the ID feeds the download. When the first entry is the one you want, `files.data[0].id` does the same job.

**Two namespaces** are deliberate. Listing runs through `client.beta.files`, whereas downloading, like uploading, runs through `client.files`.

**The pause** handles a missing file: wait a moment and list again. The five attempts and two seconds are this example's own choices. No extra completeness check is needed, since a file that is visible in the list has finished uploading.